**No API access, or a mark that returns 403**

Being unable to call the Claude API doesn't cut a platform off from the Enterprise Frontier Safeguards (EFS) eligibility list. Every version can arrive as a CSV file, accompanied by the ID of that version, on request from your Anthropic account team. Bring a 403 error on a customer-marking request to the account team as well, unless your customers apply to Anthropic directly. In that arrangement you don't mark customers, so the error is the expected response.